**I've written three paragraphs trying to explain the style I want for my slides, and I still don't think I've captured it. We did a deck last year that looked exactly right. Any better way to get this across to Claude?**

Yes, give Claude that earlier deck. When you want a presentation with a particular look, sharing a past deck as a style reference works better than describing the style in words.

Add the old slides, for example a PPTX of a previous proposal, to the conversation and tell Claude that this is the look you are after. Claude then has a concrete example to work from when it builds the new deck.